Message content and meeting transcripts are among the data that Claude can read through the Find Your Great connector, provided the user grants the matching scope (a category of data) on the consent screen. The same scope takes in the user's activities, projects, decisions and meetings. Find Your Great's Claude marketplace listing calls this scope Work Activity.